**The records arrive, but the names don't**

A platform engineer at a retailer connected the Claude add-in for Microsoft Office to Google Vertex AI. His monitoring tool shows what people asked and which workbooks were open, yet no email address appears. He suspects that he misconfigured something.

His setup is working as designed. On a direct provider deployment (Amazon Bedrock, Google Vertex AI or a gateway), Office agents send a custom OpenTelemetry collector the core audit payload: prompts, tool inputs and outputs, and document URLs. That payload is identical to the one in Claude.ai Enterprise (OAuth) mode.

These deployments lack Claude.ai account context, so the collector receives no user identity, no MCP metadata and no file upload spans. Any attribute derived from the Claude.ai user or organization profile, such as `user.email` or `organization.id`, is absent. To attribute activity to a person, he correlates `session.id` against his own identity provider logs.